**Quick one: steps to permanently remove a Linked billing app?**

Open the app in the Claude Console and go to its **Settings** tab. If you have unsaved edits there, either save them or discard them first. Find **Danger zone**, click **Delete app**, and confirm by clicking **Delete app** again. You can also start from the OAuth apps page, where the app's row menu includes **Delete**.

Be sure before you confirm. Deleting a Linked billing app (Claude Platform OAuth, currently in beta) can't be reversed, and it unlinks all of the app's customers. Anthropic doesn't email those customers about it, so tell them beforehand.